No tool was added or removed, the system prompt is stored, and a ski-resort assistant on Claude Haiku 5.5 still loses reasoning between turns. A comparison of two requests shows the difference: the description of the lift-status tool ends with a list of currently open lifts, regenerated on each call.

Preserved thinking on the Claude API checks each replayed `thinking` block against the `tools` that were sent when it was produced. Each tool's description and schema text must therefore stay frozen for the life of the conversation. A live listing inside a description counts as a re-render, and so does a refreshed token, a date or a version string.

The developer writes a fixed description, stores the `tools` array as sent, and replays it. Anything the model needs to learn later, such as a newly opened lift, is added at the tail of the transcript in an appended message.